**I have to keep thinking off on Claude Opus 5, and tags like `<thinking>` leak into the text. I added "do not think, just answer" to my prompt. Should I word it more strongly?**

Delete it. When thinking is turned off on the Claude API, an instruction telling the model not to think makes `<thinking>` and other internal tags more likely to appear in the text. Search your prompt for any line of that kind and remove it.

This advice covers Claude Opus 5 with `thinking: {"type": "disabled"}`, and it applies equally to Claude Sonnet 5.5 with `thinking: {"type": "between_tools"}`, which is that model's way of turning thinking off. If the requirement to keep thinking off ever loosens, the preferred fix is adaptive thinking, `{"type": "adaptive"}`, at a lower effort level.